**I'm fairly new here. Our team's subagents and slash commands are committed to the repo, but they vanished from Claude Code after IT pushed a policy. Did I break something?**

Probably not. Ask IT whether the managed settings include this key:

```json
{
  "strictPluginOnlyCustomization": ["skills", "agents"]
}
```

Under `strictPluginOnlyCustomization`, Claude Code doesn't load skills and subagents checked into a repo. The key also stops custom slash commands from loading out of a `.claude/commands/` or `.claude/skills/` folder, whether that folder belongs to the repo or to an individual engineer.

With this policy in place, teams share skills and subagents through a plugin in the organization's approved marketplace. Bundled skills and built-in agents continue to load.